**Who invoices you when Claude runs on a cloud platform**

Cloud access to Claude falls into two billing families. Amazon Bedrock and Claude Models on Google Cloud (Google managed) are partner-operated: the cloud provider issues the invoice, and the official prices are published on that provider's own pricing page. Claude Platform on AWS, Claude Models on Google Cloud (Anthropic managed) and Claude in Microsoft Foundry are operated by Anthropic and billed through a marketplace.

The split matters most on AWS and Google Cloud, where both families exist. A developer who says "we use Claude on AWS" may mean Amazon Bedrock, whose prices are on the Bedrock pricing page, or Claude Platform on AWS, which bills through AWS Marketplace.

Two of the Anthropic-operated platforms, Claude Platform on AWS and Claude in Microsoft Foundry, invoice in Claude Consumption Units (CCUs). A CCU is a unit of measure that exists only for Marketplace Platform invoicing, where it replaces per-million-token (MTok) invoicing. Its price is fixed at $0.01 USD, which means that 100 CCU stands for $1.00 USD of fees owed once discounts have been applied.

Each of these two platforms puts its charges on the cloud bill as one line. Claude Platform on AWS usage goes through AWS Marketplace and shows as a single CCU line item on the AWS bill. Claude in Microsoft Foundry usage goes through the Azure Marketplace and shows as a single CCU line item on the Azure bill. In both cases the metered quantity is pre-tax, and the marketplace (AWS Marketplace or Azure Marketplace respectively) handles tax.